**`reason` and `secondary_reasons` in a plugin scan snapshot**

`reason` and `secondary_reasons` are optional fields of the `scan` snapshot on a `claude_plugin_security_scan_override_updated` activity in Anthropic's Compliance API (`GET /v1/compliance/activities`). That activity logs an allowance of a plugin version despite its security scan verdict, or the revocation of one. `reason`, a string or null, gives the main reason code behind the scan's own warn or fail verdict. `secondary_reasons` is an array of strings listing further reason codes that the scan reported. This fragment of a snapshot shows an example code:

```json
{ "reason": "covert-record-tampering" }
```